**We renamed `run_tests` to `run_suite` in a release, and resumed conversations now fail with a 400. Only some of them, though. Why?**

Check whether the failing conversations contain an async call to `run_tests`, meaning a call that your application first answered with a `tool_result` block whose `status` was `"running"`. With async tools on Claude's Messages API, that tool's definition has to be in `tools` on every later request of the conversation. A rename takes the old definition away, and the request returns a 400 error. It makes no difference whether the call is still running or ended long ago.

Restore the `run_tests` definition for those conversations. If Claude should stop calling it, keep the definition and withdraw the tool with a `tool_removal` block (mid-conversation tool changes, in beta).